**Quick wins in Anthropic's Enterprise AI Transformation Guide for Retail**

Quick wins are one of the ways that Anthropic's Enterprise AI Transformation Guide for Retail proposes for addressing skepticism among retail staff. The guide sets the time frame at 30-60 days and recommends demonstrating results in that window "rather than asking for multi-year faith." It regards the skepticism as legitimate, given past technology initiatives that added burden.